A production supervisor using Claude for Manufacturing (anthropics/claude-plugins-official) wonders how last night's machine breakdown ends up in the daily report, and whether the report needs the floor described again every day.

Handoff contracts, the files in `shared/contracts/` that fix the data passed between skills, cover both. `downtime-record.md` passes from `breakdown-diagnosis` to `daily-production-report` in chain 4, one of the plugin's numbered skill sequences. `floor-layout.md`, in chain 3, is emitted by `daily-production-report` in its setup turn, stored in the plant profile, and read by every later run of that same skill, so the layout is captured at setup and reused. On the design side, `variant-manifest.md` passes from `design-space-explore` to `trade-study-report` and has no chain number assigned.